Before contacting Anthropic about a particular Claude API call, find its request ID. Where it lives in the Anthropic TypeScript SDK depends on how the call was made. After `client.messages.create()` and most other methods, it is `_request_id` on the returned object itself, not on anything nested inside. A message assembled from a stream lacks that property, so a `client.messages.stream()` call exposes `stream.request_id`, which can be read inside a `text` event handler or once the final message is in:

```typescript
const stream = client.messages.stream(params);
await stream.finalMessage();
console.log(stream.request_id);
```